# Rollout checklist: Claude Code models on Bedrock, Agent Platform or Foundry

This checklist is for administrators who run Claude Code through Amazon Bedrock, Google Cloud's Agent Platform or Microsoft Foundry.

**Routing**

- [ ] List each model version that must go to a specific inference profile, version name or deployment, whether for governance, cost allocation or regional routing.
- [ ] Add those versions to `modelOverrides`, the setting that maps Anthropic model IDs to provider IDs. This `settings.json` entry directs all Opus 4.6 calls to one Bedrock inference profile:

```json
{
  "modelOverrides": {
    "claude-opus-4-6": "arn:aws:bedrock:us-east-1:123456789012:inference-profile/example"
  }
}
```

**Allowlist**

- [ ] If you deploy both `availableModels` (the model allowlist) and `modelPicker` (custom rows for the `/model` picker, v2.1.242 or later), compare them. Listing a model in `modelPicker` does not exempt it from the allowlist.
- [ ] Review the effect before adding a listed model to `availableModels`, because a specific model ID narrows the wildcard entry for its family.

**Verification**

Open `/model` in a test session. Claude Code evaluates every `modelPicker` row against the session before drawing the picker, so compare what you see with these outcomes:

- [ ] An absent row may name a model Claude Code can't serve, such as a retired one or one your organization lacks access to. It may also be a row that failed to parse; the remaining rows are kept in that case.
- [ ] A grayed-out row is not selectable yet. It moves to the bottom of the list and displays the reason.
- [ ] A picker showing only built-in models can mean that every custom row was dropped. Claude Code then retains the built-in lineup, with the allowlist filtering it as usual.